**Q: Is there a place in the protocol for telling the trial participants themselves about unanticipated problems? What if it doesn't apply to my study?**

Section 8.4.3, "Reporting Unanticipated Problems to Participants", serves that purpose in the NIH/FDA protocol template that comes with Anthropic's clinical-trial-protocol skill. It asks you to describe how participants will be informed about unanticipated problems (UPs), on an individual or aggregate level. If the topic does not apply to your trial, keep the heading and note it as not applicable. That follows the template's general rule of including every section, in the same order, even those that are not applicable.